Deep Dive is the name of step 3 in the system-design skill of Anthropic's Engineering plugin (GitHub repository anthropics/knowledge-work-plugins). Five topics fall under it: data model design; API endpoint design, for which the skill names REST, GraphQL and gRPC; caching strategy; queue/event design; and error handling and retry logic. The step follows High-Level Design and precedes Scale and Reliability.